A business whose site runs on Shopify, WordPress or Wix is covered by name in the compatibility claim of a customer support plugin in the Claude marketplace. Sites built some other way are covered as well, since the same listing says it works with any website. The plugin making this claim is Chatway's, which appears under the title "Omnichannel Customer Support - Chatway".